An account manager finishes a call with a customer and faces the usual follow-up chores: note what was discussed, correct an outdated field, adjust the open tasks, and sketch a plan for the next few months. Reading data through an assistant would not save her that work, because the changes have to land in her team's system, Gainsight CS. The Claude marketplace listing for Gainsight (CS) says Claude can act on Gainsight as well as read from it. It names four kinds of action with write-back to Gainsight: updating records, managing CTAs, logging activities and building success plans. Write-back means the change is saved into Gainsight itself. Among the tools the listing names are create_timeline_activity, manage_cockpit_actions and manage_success_plan_actions.